AI Fluency for pK-12 Educators is the resource that trainers can return to after finishing the AI Fluency for pK-12 Train the Trainer kit on Claude Academy. It can be revisited at any time. The reason to go back is to keep deepening the trainer's own practice.